**Reading the "Skill changed outside Terraform" plan message**

The Anthropic Terraform provider prints "Skill changed outside Terraform" as a warning when a version of an `anthropic_skill` was published by some route other than Terraform. It appears in the next plan, which can't display what differs in the skill's files. Alongside the warning, Terraform proposes to publish the files declared in your configuration as a new version. The next apply carries out that proposal.